While watching the process list, a build engineer notices git commands during a Claude Code session and wants to know what triggers them. The diff mod, the plugin behind the `/diff` pane of uncommitted changes, reads the working tree only in a fetch, its read of the repository's changes. A fetch happens for an open pane after an edit that landed or a shell command that ran, or just before a pane opens.

Two reads have no counterpart in the built-in panel. One is a `git status` at a pane's first fetch, which stands in for the change time the built-in dates a moved file by. The other is the repeated fetching by an open nobody asked for, after its first fetch did not open the pane. It fetches once after a later edit or shell command lands, and once more when one landed during a fetch.